A neighborhood organizer has a folder of engineering material about a pollution problem and needs neighbors to understand it well enough to sign on in support. The Tahoe Lead Removal Project faced this when it sought backing for taking six miles of lead cable out of Lake Tahoe. According to Anthropic's case study, Claude helped translate complex technical information into accessible materials for public engagement and petition drives. The project went on to gather 832 petition signatures, which the case study presents as demonstrating broad community support for removal. The case study calls this informed community engagement: residents were given plain explanations of technical findings, and the signatures showed that the community stood behind removing the cables.